**Dropout adjustment in the clinical-trial-protocol skill**

Anthropic's clinical-trial-protocol skill adjusts the calculated sample size for dropout in protocol Section 9.2. The expected dropout rate, typically 15%, is supported by citing similar trials, and the adjustment accounts for participants lost to follow-up, withdrawals and missing data. It is applied per arm, and the protocol shows the formula, with bracketed placeholders filled in for the trial:

```
Adjusted N = N / (1 - dropout rate)
Adjusted N per arm = [n_per_arm] / (1 - [dropout]) = [adjusted_n_per_arm]
Total enrollment: [adjusted_n_total]
```